Browsing the `examples/` directory of one particular Anthropic SDK turns up runnable programs but none about refusal fallback, meaning no sample of client-side middleware registration, fallback state or the server-side `fallbacks` parameter. Every other Anthropic SDK repository on GitHub carries those samples. The one that does not is Rust, in the repository named `anthropic-sdk-rust`, so a Rust developer can use its examples for other subjects but will not find a `fallbacks` program among them.